Length-capped, schema-validated JSON is the form in which content from untrusted GP (general partner) documents is passed on inside the Valuation Reviewer managed agent, a template in Anthropic's anthropics/financial-services repository. The tier producing that JSON has no connectors at all and holds just two tools, `Read` and `Grep`. It is also the only tier in contact with the untrusted packages, and its name is `package-reader`.